Someone who needs parcel prices can ask Claude, "List available courier services and pricing for my parcel", and someone setting up tracking notifications can ask, "How do I set up webhooks for tracking updates?" Other suggestions are "Show me how to authenticate with the Voila API", "Help me integrate Voila with Mintsoft" and "Create a shipment using Smart Shipping to a UK address". All five example prompts come from the Claude marketplace listing for the Voila API plugin, a guide to The Despatch Company's Voila API.